**Q: Where should I be standing when I run `--resume` so Claude Code goes back into the session's worktree? Do I `cd` into it first?**

You don't need to. Resume with `--resume` from the main checkout or from another directory of the repository, and Claude Code re-enters the worktree of a session that ended isolated there and that you didn't exit:

```bash
claude --resume <session-id>
```

Launching from inside the worktree also works when it's one Claude Code created with git under `.claude/worktrees/`. For any other worktree, launching from inside it works only if Claude Code can vouch for it from there, so start those from the main checkout. In every case, Claude Code first verifies that the worktree is still a checkout separate from the main one.